Claude Managed Agents cloud sandboxes, the isolated containers configured through `type: cloud` environments, have this platform availability:

- Claude API: beta
- Claude Platform on AWS: beta
- Claude Models on Google Cloud (Anthropic managed): beta

The status is identical across the three platforms, so picking one over another does not take the feature out of beta. The Google Cloud entry refers specifically to the Anthropic managed offering.